Preserved thinking, the Claude API feature under which earlier `thinking` blocks are replayed in later requests, yields to safety and privacy. A secret, injected text or personal data that must be deleted comes out of `system` and `tools` everywhere, running conversations included. All thinking blocks in those conversations are deleted as well, because each block can repeat the text and its contents cannot be read or edited. Setting `prefix_mismatch_behavior` to `"drop_block"` is not enough, since it leaves the blocks in the stored history.